The same search feature has slid from one cycle to the next three times on Aisha's marketplace team, and whenever work runs long, nobody knows what to drop. As product manager, she wants the next plan to handle both problems.

Two tips in the `/sprint-planning` skill, from Anthropic's product-management plugin (repository anthropics/knowledge-work-plugins), apply. The first is to identify stretch items, so the team knows what to cut if things take longer than expected. In the skill's backlog template, stretch items are ranked P2. The second is to carry over honestly: "If something didn't ship, understand why before re-committing." Carryover, meaning work unfinished from the last sprint, is one of the inputs the skill asks for. Aisha marks the cuttable work as P2 and finds out why the search feature slipped before promising it again.